**Q: New to this. My Swift app uses App Attest to reach Claude, but I can't get it going in the Simulator. What am I missing?**

A physical device. App Attest, the Apple service your app uses to prove to Anthropic that it is a genuine build, can't be performed in the Simulator. Hardware that lacks a Secure Enclave can't perform it either.

While you're developing in the Simulator, authenticate to the Claude API with an API key instead. To exercise App Attest, run the app on real hardware with a Secure Enclave. Remember too that the Claude for Foundation Models Swift package, which apps use for App Attest, is in beta and requires the OS 27 betas.